Members of a Claude Team or Enterprise organization may be able to read the files of a plugin that an Owner meant to hide, and Claude may load its skills. This happens when the hidden plugin's folder is nested in the folder of another plugin that those members can see. One way the skills get loaded is a `skills` path in the outer plugin's `plugin.json` that covers them. To avoid both effects, don't nest a plugin you intend to set to **Not available** inside another plugin's folder.